In a pub-trivia host bot built on `claude-sonnet-5-5`, several players can answer before Claude replies, so the history often has consecutive `user` messages. A 400 from the Claude API says the thinking block at `messages.1.content.0` "is bound to a different conversation," yet index 1 of the array is a player's answer.

This preserved thinking error, raised when content before a thinking block changed, counts messages differently from the array. A second message of the same role in a row, or a `role: "system"` message, counts as part of the message before it. The position named can therefore be lower than the real index.

With such a history, don't rely on the position when fixing by hand. Remove every `thinking` and `redacted_thinking` block, keep the rest, and resend. The `path` of an `input_transformations` entry, by contrast, counts every message separately.